"Execute risk workflows powered by the D&B Commercial Graph™" is the one-line tagline on a Claude marketplace listing from Dun & Bradstreet. Teams looking to run such risk work through Claude can find that listing at claude.com/marketplace/plugins/dnb-risk-analytics and add the plugin to Claude from there. The plugin is called D&B Risk Analytics.